One line giving a total count broken into categories is all a business owner should see of routine mail such as automated reports, platform notifications, already-accepted calendar invites, shipping notices, newsletters and receipts. Claude is told never to list these messages individually, though any category can be shown when the owner asks for it. This reporting rule applies to the bucket named "Handled" in the inbox-manager skill of Anthropic's Small Business plugin.